Twelve access-denied entries after three key checks in Claude, or eight after two, follow a predictable pattern: four per check. This applies to an AWS KMS key set up for Claude's customer-managed encryption keys (CMEK). The errors are expected behavior and can be filtered out, and the place where AWS records them is CloudTrail.